When a Zoom Video SDK feature won't work on an account, or a license can't be assigned, three checks narrow down the cause: has Video SDK been enabled for the account, what plan and entitlements does the account carry, and does the app rely on UI Toolkit features that need paid add-ons? These three questions come from the "What to Ask" list in "Video SDK Licensing and Account Prereqs", a reference in the video-sdk skill of the partner-built Zoom Plugin for Claude.